**Hyphens in a plugin skill's command where the folder name has other characters**

If a Claude Code plugin skill answers to a command with hyphens that its folder name lacks, the folder name probably holds characters that Claude Code refuses, such as a control character or `<`. Folders under a plugin's `skills/` directory or its manifest's `skills` paths get this treatment: the skill still loads, and hyphens stand in for the refused characters. Other skills and custom commands get no such conversion. They don't load at all once their directory or file name is refused, and the folder or file has to be renamed to drop the characters.